**Checking my notes: in Anthropic's code review webinar, human review time is what's measured and revert and incident rates act as the guardrail. Correct?**

Correct. Anthropic's webinar "How the Claude Code team does code review," scheduled for November 18, 2026 with Claude Code PM Morgan Westlee Lunt, lists this topic as "How to measure human review time, with revert and incident rates as the guardrail." Human review time is the quantity being measured. The guardrail consists of two rates: the revert rate, which concerns merged changes that get undone, and the incident rate. The revert rate also appears in Anthropic's description of the session, which says the company cut it by more than 40%.